Duplicate actions in a Zoom Meeting SDK Web Client View app are avoided by making callback, promise and event handlers idempotent, so that running one twice does no more than running it once. Such an app should also tie meeting or session state changes to each participant's identity and role, and deal explicitly with reconnects and waiting-room transitions. These recommendations form step 4, "Confirm Event/State Handling", of the preflight runbook in the Zoom plugin from Anthropic's knowledge-work-plugins repository.